**RAINN builds with Claude, so I figure survivors' messages must pass through the AI at some point?**

According to RAINN's CTO, they do not. William Bondurant of RAINN (the Rape, Abuse & Incest National Network) said that survivor conversations stay inside the organization's own environment and are "never sent to the AI tools we build with." He also said that every survivor-facing channel is encrypted end to end. The Signal integration shows the split. RAINN's engineers built the pipeline that redacts personal details with Claude Code's help, but Bondurant said the redaction runs entirely in RAINN's own system and the survivor's message is never sent to or stored by Claude.